Suppose several threads in a Claude project need to reach something on the network that they currently can't. In Projects, a public beta for Pro, Max, Ultra, Team, and Enterprise plans, Claude runs each task as a thread, and a thread is a Claude Code cloud session unless you let it run on your computer. For the threads running in the cloud, network reach is something you can change, and the place to change it is the configuration of the cloud environment.